Tomás is privacy counsel at a manufacturer, his only client. Curious, he types `/ai-governance-legal:matter-workspace list` in the ai-governance-legal plugin from Anthropic's claude-for-legal repository and wonders why no table of matters comes back.

The matter-workspace skill first reads the `## Matter workspaces` section of the practice-level CLAUDE.md, the plugin's practice profile. When `Enabled` is `✗`, the skill does not run. It tells Claude not to raise an error, because the disabled state is the expected one for in-house users. Claude is instead to explain that workspaces are off, since an in-house practice with one client works from practice-level context automatically. A user who actually works across multiple clients is pointed to this command and told to select a private-practice setting:

```
/ai-governance-legal:cold-start-interview --redo
```

For someone in Tomás's position, the message ends: "Otherwise, you don't need `/matter-workspace` at all."